No SDK script is needed to test a manual thinking budget that spans tool calls on the Claude API. The request body can be written in YAML, with `type: enabled` and `budget_tokens: 10000` under `thinking`, and passed on standard input. The `interleaved-thinking-2025-05-14` beta header, deprecated on Claude Sonnet 4.6 yet functional, goes in the `--beta` flag of the `ant` CLI command `ant beta:messages create`.

```bash
ant beta:messages create --beta interleaved-thinking-2025-05-14 <<'YAML'
model: claude-sonnet-4-6
max_tokens: 16000
thinking:
  type: enabled
  budget_tokens: 10000
tools:
  - name: calculator
    description: Perform arithmetic calculations.
    input_schema:
      type: object
      properties:
        expression:
          type: string
          description: The math expression to evaluate.
      required:
        - expression
messages:
  - role: user
    content: "What's the total revenue if we sold 150 units of product A at $50 each?"
YAML
```